Custom widgets in Claude for iOS, the Home Screen widgets that Claude makes when asked in a chat (in beta on the Pro, Max, and Ultra plans), require the latest version of the Claude app on an iPhone with iOS 26.4 or later or an iPad with iPadOS 26.4 or later. The extra large size has a stricter requirement: an iPad, or an iPhone with iOS 27. For an older widget, ask Claude to add the iPad size. Claude makes the best widgets with the newest Opus or Sonnet model.